**A channel's own Bundle counts toward repository write access**

A channel's own Bundle is one of the Bundles that Claude Tag manages, and it takes part in deciding what a session may do with a GitHub repository. The rule covers every Bundle of the session: if any of them grants write access, the session can write, even when another Bundle grants the repository as read-only. Removing a repository from one Bundle through the Claude Tag API (beta, Claude Enterprise organizations only) therefore leaves writing possible while any other Bundle, managed or not, still grants it.